# Scoping memo: what a scheduled WIF reporting job should and should not attempt

A platform team wants a nightly job that reports on its Workload Identity Federation (WIF) setup in Claude Platform and tidies it. The job runs with a federated token, meaning an `org:admin` OAuth token that acts as a service account.

## In scope

**Rules grouped by issuer.** A federation issuer is a registered OIDC provider, and a federation rule binds it to a service account. In Python, `rules.list()` accepts an optional `issuer_id` filter:

```python
import anthropic

client = anthropic.Anthropic()

for issuer in client.organization.federation.issuers.list(limit=100):
    print(issuer.name)
    for rule in client.organization.federation.rules.list(issuer_id=issuer.id):
        print(f"  {rule.id}: {rule.name}")
```

The value 100 is the largest page size. The range starts at 1 and the default is 20. Over raw HTTP, the job would pass each response's `next_page` as the `page` parameter of the following request. The list of workspaces for a rule needs no cursor, since it arrives complete.

**Retiring a workspace-scoped rule.** `client.organization.federation.rules.archive("fdrl_...")` returns an object whose `id` and `archived_at` can go into the report.

## Out of scope

**Changing the admin roster.** A federated token cannot invite, change or remove organization admins.

**Editing certain issuers.** OAuth callers cannot update an issuer that backs a rule scoped to anything except `workspace:developer` or `workspace:inference`, such as `org:admin` or `workspace:manage_tunnels`. If the bootstrap rule that grants this job its token shares an issuer with deploy rules, that issuer is closed to API updates. A dedicated issuer for the bootstrap rule avoids the overlap.